**Can the Claude Code Telegram bot react to incoming messages with any emoji I like? And how do I switch that off?**

Only certain emoji work. The Telegram plugin's `ackReaction` key in `access.json` sets the reaction the bot puts on an inbound message when it is received, and the value has to come from Telegram's fixed whitelist of reaction emoji. 👀 is on that list, as are 👍, 🔥 and 🎉. An emoji outside the whitelist is silently ignored, so you get no reaction and no error.

```jsonc
"ackReaction": "👀"
```

Setting the key to an empty string disables the acknowledgement reaction. Both changes can be made from Claude Code:

```
/telegram:access set ackReaction 👀
/telegram:access set ackReaction ""
```